**Fiat alignment in tres-invoice-bill-matching**

Fiat alignment is an optional step in the `tres-invoice-bill-matching` skill of the TRES Finance plugin for Claude Code. Claude compares the sub-transaction's `fiatValue` with the `origAmount` of the matched ERP invoice or bill, and there are three cases. If `fiatValue` is null or 0, Claude asks whether to align it to `origAmount` so the bill or invoice closes fully. If the two values differ, Claude asks whether to change the transaction's fiat value to the target amount. Neither question has a default answer, and each requires an explicit yes. If the values match, the step is skipped.